The math-olympiad skill, the Math Olympiad Solver in the math-olympiad plugin of the anthropics/claude-plugins-official repository, runs a standard workflow that it calls tight-budget. That workflow uses 8 solvers, takes about 15 minutes and relies on pure reasoning. When it abstains, meaning it ends without a confident solution, the skill falls back to deep mode. Its stated reasoning is that a problem the quick pass could not close may need more time, not more capability.